**Three child orgs, one parent key. How many `axt-verify` jobs?**

Three. `axt-verify`, Anthropic's verifier for the Access Transparency transparency log (in beta), covers one organization per copy, and every organization has a log of its own. With a parent-organization Compliance Access Key, schedule one copy for each child organization and give each its own `--org` value and its own `--state` file, which stores that copy's last verified checkpoint and progress:

```bash
axt-verify --org <child A UUID> --state /var/lib/axt-verify/<child A UUID>.state run
axt-verify --org <child B UUID> --state /var/lib/axt-verify/<child B UUID>.state run
axt-verify --org <child C UUID> --state /var/lib/axt-verify/<child C UUID>.state run
```

Look up each child's UUID in the Claude Console rather than in Compliance API responses.